Enterprise Frontier Safeguards (EFS) combines the privacy of zero data retention with what Anthropic calls "state-of-the-art safeguards for detecting misuse." Anthropic described developing EFS with its customers in an article dated September 1, 2026, which is titled "Developing Enterprise Frontier Safeguards with our customers."